**Which "create" tools does Pushwoosh ManyMoney list? I want the exact names.**

The creation tools in Pushwoosh ManyMoney, a Claude marketplace plugin that links an AI client to a Pushwoosh project, include nine with these names. On the account and access side there are `create_account_group`, `create_account_invite` and `create_api_token`. For apps, the plugin has `create_application` and `create_application_group`. Dashboards get two tools, `create_dashboard` and `create_dashboard_widget`. The last two are `create_campaign` and `create_cloud_page`. According to the plugin's listing, every action runs under your own Pushwoosh permissions, and sending live messages is intentionally not exposed.